**@-mentions before the first message in a local Desktop session**

An @-mention in Claude Code normally tells Claude to run a subagent for one task, but it has a broader effect in one case. In a local Desktop session, if you type `@` and select a user-level subagent before sending your first message, the whole session runs with that subagent's system prompt and tool restrictions. User-level subagents are the ones kept in `~/.claude/agents/`.